**Hit the tool limit error nowhere near 500 calls. Miscount?**

*I knew about the 500-reply cap in self-hosted Claude Managed Agents, but my agent had made only a handful of calls on one very large task when `tool_use_limit_reached_error` appeared.*

Probably not a miscount, because that error has two causes and the 500-reply streak is only one of them. Read the error's message. If it begins with this text, the model's replies ran out of room during a tool call:

```
This turn stopped because 5 model responses
```

The remedy is to ask for the work in smaller pieces. For example, request one part of the task per message instead of the whole thing at once. A `user.message` also gets the session moving again, so your first smaller request can be the message that continues it.